**Q: We've embarrassed ourselves before by cold-emailing someone a colleague already knew. How does Anthropic's deal-sourcing skill check for that?**

That is the job of its CRM check step, which runs before any outreach to see whether the company or founder is already known to the firm. The deal-sourcing skill in anthropics/financial-services tells Claude to do four things. It should search the user's Gmail for prior correspondence with the company or founder. It should search Slack for internal mentions or prior discussions about the target. It should ask the user directly: "Have you or your team had any prior contact with [Company]?" Finally, it should flag any existing relationships, prior passes (earlier decisions not to pursue the company), or known context.